**How to Prepare for the employment-legal Cold-Start Interview**

The cold-start interview is the setup step for the employment-legal plugin in Anthropic's claude-for-legal repository. Its skill file directs Claude to extract answers from existing documents where the user has them, so gathering material first replaces much of the question-and-answer work.

1. **Find a description of the business.** Part 1, the footprint (2-3 minutes), starts by asking what the company does. The skill treats this as the single most important context, since the playbooks of a SaaS vendor, a hardware distributor and a services firm are completely different. A link to the company website, "about" page, Wikipedia article or latest 10-K is enough. One sentence also works: what you sell, to whom, and how (direct sales, channel, marketplace or subscription).

2. **Pull a record of where employees are.** A jurisdiction table, a state-by-state coverage memo, or a list of active employee locations from your HRIS (HR information system) all qualify. Paste it or share a file path. This footprint feeds /wage-hour-qa, /worker-classification, /hiring-review, /termination-review and /policy-drafting, because wage-hour questions, classification checks and handbook supplements branch on jurisdiction.

3. **Locate team-level policy.** Part 2, the review triggers, asks for a shared playbook, escalation matrix or delegation-of-authority policy set by the team or department. That becomes the baseline, and your personal overrides are asked about separately.

4. **Collect templates.** A termination checklist, severance template, offer-letter template or review-trigger playbook gives Claude the triggers and escalation points to extract.

If a document does not exist, answer "no" and take the questions. The skill then has Claude offer standalone write-ups of what it captured: an editable jurisdiction table when no jurisdiction list was uploaded, and a termination-review checklist with a high-risk-flag memo, formatted for HR partners, when no termination checklist or severance template was uploaded.